**Claude Design: consistency, editing and usage limits**

Claude Design is Anthropic's product for creating designs with Claude on an editable canvas. In the article "Claude Design now stays on brand for daily work," Anthropic announced four changes: the product sticks to a user's design system across projects, works fluidly with Claude Code, allows direct editing on the canvas, and connects to more tools. The same article gave Claude Design a new home in the sidebar of the Claude desktop app.

Brand consistency rests on the design system, meaning the set of components that a team's work is built from. Anthropic rebuilt the import for these systems to add flexibility and precision. A user can bring in one system or several, and they can come from a GitHub repo, from design files, or from raw uploads. Inside Claude Design, Claude then builds with the imported components, compares its output with the design system, and corrects the work before showing it to the user.

Direct editing comes from a new editor, which offers fine-grained control over every element of a design. Its layout controls let the user drag, resize, and align elements. According to Anthropic, hundreds of stability fixes make the editor hold up under real use.

The article also described a change in how usage is counted. Claude Design now shares its usage limits with the rest of a person's work with Claude, including Claude Code. Anthropic said that most people will get much more headroom to create as a result, and that those who hit limits will do so less often.